**Q: The fraud-detection state policy crawl commits and pushes after each state, doesn't it?**

It commits after each state but does not push each time. `state-policy/CRAWL.md`, in the fraud-detection skill of Anthropic's healthcare plugin (anthropics/healthcare), ends every tick of the loop, which covers one state, by having Claude commit two files: the new config `<state>.json` and the updated checklist `STATES.md`. The commit message follows this template, where `<ST>` stands for the state:

```
state-policy: add <ST> scraper config
```

On pushing, the instruction is "Don't push every tick". Claude pushes every ~5 states, or when it is stopping the loop.